**One edit with chart values, two edits on Docker Compose**

How a Claude Enterprise MCP tunnel was deployed decides where a route is written. With Helm, Argo CD, or `kubectl apply`, it goes in the chart values at `gateway.config.routes`:

```yaml
gateway:
  config:
    routes:
      docs: http://docs-mcp.example.corp:8080
```

Docker Compose splits the work. The same line goes under `routes` in `config/mcp-proxy.yaml`, and an entry such as `- name: docs` must also be placed under `servers` in `config/tunnel-client.yaml`.